**`the server answered 535`**

`the server answered 535` is a mail error on a self-hosted Claude Managed Agents server that points at the credentials used for risk detection email. It appears in the server log and in `check-mail` output. Fix it by correcting `mail.username` or the mail password, which is supplied through the `CMA_MAIL__PASSWORD` environment variable, and then restart the server.